Justification for Dose (4.3) is the protocol subsection where Anthropic's clinical-trial-protocol skill (anthropics/healthcare) has Claude explain a drug dose. It draws on the Phase 1 MTD/RP2D (maximum tolerated dose or recommended Phase 2 dose), Phase 2 dose-finding, PK/PD (pharmacokinetic/pharmacodynamic) modeling, preclinical data such as animal studies and HED (human equivalent dose) calculation, and prior clinical data. Route and frequency are explained, and specific studies are cited. For devices, it covers device specifications and settings, procedure specifications such as surgical technique or implantation approach, and the rationale for procedure timing or frequency.